**The edge-only assumption in Claude bounding box work**

The edge-only assumption is the belief that Claude leaves an image alone whenever both sides fit within the model's maximum edge length. It is false, and it causes misaligned coordinates more often than any other mistake. Claude also enforces a visual token limit, counted as `⌈width / 28⌉ × ⌈height / 28⌉`. A 1200×1200 image is well under the standard tier's 1,568 px edge limit, yet its 43 × 43 = 1,849 tokens exceed that tier's 1,568-token budget, so the boxes refer to a smaller copy.